After refining a news report with Claude in a chat, you can make the whole routine repeatable on demand, including the feedback you gave. Stay in that conversation and ask Claude to do everything again whenever you say a chosen phrase, such as "give me my weekly news report." The saved routine is called a skill, and the report can then be run whenever you like. In cases where Claude is unable to save it, request step-by-step instructions instead. Claude Academy teaches this in AI Fluency for Scientists (beta).